**`tool_result` blocks only while server work is unfinished**

`tool_result` blocks are the only content that a `user` message can contain in the Claude Messages API while a server tool call, an MCP connector call, or a run of Claude's code is unfinished. This rule matters when those features are used beside async tools. If the user has written text, keep it until a response leaves none of those calls or runs unfinished.